**Q: I've always figured a Claude model's retirement happens everywhere at once. Does that hold for Claude Sonnet 4.5?**

No, retirement depends on who operates the platform. On Anthropic-operated platforms, Claude Sonnet 4.5 is already retired, and Anthropic's Model deprecations page gives the retirement date along with the recommended replacement. Partner-operated platforms choose their own retirement schedules, so the model's status there has to be checked against that partner's schedule.

This matters if you relied on context awareness, the automatic tracking of remaining context window space. Claude Sonnet 4.5 is one of just two models that have it, and Claude Haiku 4.5 is the other.